A Python tutor built a refactoring routine for his course projects. Claude ran the tests once after the first change, then made several more edits without running them again. His instruction read simply "Run the tests".

The routine is a Claude Code skill, stored in a `SKILL.md` file. Claude Code adds a skill's content to the conversation when the skill is invoked and doesn't re-read the file on later turns. Guidance that Claude should apply with judgment therefore needs wording that covers the whole task:

```text
Run the tests after every edit
```

He replaces the shorter sentence with that one. Rewording suits guidance applied with judgment. For a rule that must hold every time, the fix is a hook, which Claude Code runs when its event occurs, whether or not Claude is following the skill.